**Sending a timestamp to Claude without losing cache hits**

A Claude API application that needs to tell the model the current time can do so and still benefit from prompt caching. The timestamp moves out of the system prompt into the user message, and the system prompt block gets its own cache marker, shown here in Python:

```python
system = [{"type": "text", "text": SYSTEM_PROMPT, "cache_control": {"type": "ephemeral"}}]
messages = [{"role": "user", "content": f"[session_started={datetime.now().isoformat()}]\n{question}"}]
```

Nothing is withheld from the model, while repeat calls stop paying the full input rate for the static text. The technique is to keep the prefix byte-stable and push anything volatile below the breakpoint.